**Questions from an Owner of a HIPAA-ready organization about Claude Design**

*Which settings let projects move from standalone Claude Design to Claude?*
With the HIPAA-ready configuration, an owner turns on Artifacts and Design. Moved projects are private to their owner on arrival.

*Can people move their own design systems?*
Not under this configuration. Design systems move only when an owner also turns on Design systems and runs "Move everything," which moves the organization's work together.

*Can we use the other artifact types in Claude?*
Yes. Claude Docs, Slides, Design, Dashboards, and Motion can be turned on in Organization settings > Artifacts once an owner accepts the terms.

*Does our BAA cover them?*
No. The business associate agreement excludes those five artifact types, moved projects and design systems, and standalone Claude Design itself. Keep protected health information (PHI) out of each of them.

*Why can't anyone open the standalone site to start?*
It may be off for the organization, which can happen after an upgrade from a Team plan to an Enterprise plan. An Owner turns it on in Organization settings > Claude Design, and with custom roles also adds Claude Design [standalone] to each person's role. Moving and downloading are both unavailable while it's off, and the site closes on December 14, 2026.

*What happens if we later remove Artifacts from someone's role?*
Their moved projects aren't deleted. Opening from a link, exporting, and deleting remain possible. Editing, changing sharing, and using Claude on those projects return only when the role has Artifacts again.